**`search_flights`: a strict tool example (Python SDK)**

`search_flights` below is a Claude API tool defined with `"strict": True`, so its parameters exactly match the schema when the stop reason is `tool_use`. The schema requires `destination` and `departure_date`, limits the optional `passengers` to the integers 1 through 10, and sets `"additionalProperties": False`. The request uses `claude-opus-5-6`.

```python
client = anthropic.Anthropic()

response = client.messages.create(
    model="claude-opus-5-6",
    max_tokens=1024,
    messages=[
        {
            "role": "user",
            "content": "Search for flights to Tokyo departing June 1, 2026",
        }
    ],
    tools=[
        {
            "name": "search_flights",
            "strict": True,
            "input_schema": {
                "type": "object",
                "properties": {
                    "destination": {"type": "string"},
                    "departure_date": {"type": "string", "format": "date"},
                    "passengers": {
                        "type": "integer",
                        "enum": [1, 2, 3, 4, 5, 6, 7, 8, 9, 10],
                    },
                },
                "required": ["destination", "departure_date"],
                "additionalProperties": False,
            },
        }
    ],
)

print(response)
```